Genealogy hobbyists watch Claude write up an ancestor's life story word by word. Afterward the app archives the reply, and the developer has been calling the API a second time without streaming just to obtain one complete object.

A single request is enough with `com.anthropic.helpers.MessageAccumulator` from the Anthropic Java SDK. It records the events of a stream as they are processed and assembles a `Message` similar to what the non-streaming API would have returned.

```java
MessageAccumulator messageAccumulator = MessageAccumulator.create();

try (StreamResponse<RawMessageStreamEvent> streamResponse =
         client.messages().createStreaming(createParams)) {
    streamResponse.stream()
        .peek(messageAccumulator::accumulate)
        .forEach(event -> IO.println(event));
}

Message message = messageAccumulator.message();
```

The steps are to create the accumulator, give it each event, and call `message()` after the stream. `client` is an `AnthropicClient` and `createParams` a `MessageCreateParams`. Code that needs a `BetaMessage` uses `BetaMessageAccumulator` in the same manner.